Claude Duet, a proactive agent, can help with work a user couldn't do before when the user starts from their true goal. The method is to look at the to-do list as a whole and ask what underlies it. Sending a newsletter, following up on leads and asking for referrals, for example, are all about finding new clients. The user likely chose those tasks to fit their own time and skills. AI has different strengths, so the user can state the goal and let Claude Duet figure out the best way to reach it.